**Seeing an MCP integration from the client's side**

To learn whether an application is connected to a Model Context Protocol (MCP) server, and what the application recorded about that connection, look at the client itself. Most MCP clients, including Claude Desktop, make their logs and connection state visible. These facilities are called client developer tools, and they complement the other two MCP debugging aids: testing in the MCP Inspector and reading the server's logs.